**Design note: evidence we rely on when tuning a workflow agent**

Our agent runs on Claude Managed Agents (beta) and uses dynamic workflows: it writes a workflow, and a workflow run carries that out through phases and threads (separate event streams in one session). This note sets out how the team investigates runs.

*Triggers.* We read a run's workflow after the first run that follows a system prompt change, when a phase is open and no thread is created, and when results vary between runs.

*Thread-level inputs.* We look at two items for each thread. One is the first input from the workflow, found as an `agent.thread_message_received` event on that thread's own stream. The other applies to agents the workflow defined: their system prompt, in the `system` field of the thread's `agent`.

*Getting the workflow.* The agent has to print it from its own context. An `agent.thread_context_compacted` event on the primary thread means that the agent may have lost it, so we check for that event when a request comes back empty or doubtful.

*When the workflow is out of reach.* This happens, for example, if no run has occurred, a run is still open, the session is archived, the agent no longer has the workflow, or the phase names it prints fail to match `workflow_run.created`. For an open run we wait for the end, unless it is paused, its state is unclear, or it could run for hours. In the remaining cases we make the change from events and threads, and the change description says that the reasoning is an inference from them, not from the workflow.